A university library has an agent that catalogs donations through a desktop program, and the developer is moving it to Claude Fable 5.2 on Claude Platform on AWS. He assumes that running on AWS means his older desktop-control definition will still be accepted.

The exception he has in mind covers Amazon Bedrock only. Claude Fable 5.2 and Claude Mythos 5.2 reject the earlier computer use tool `computer_20251124` everywhere except Amazon Bedrock, and they reject `computer_20250124` everywhere. Both models take the computer toolset wherever computer use is offered, which includes Claude Platform on AWS for Claude Fable 5.2.

The toolset is the current, GA way to let Claude operate a desktop through screenshots, mouse and keyboard. He should send one `tools` entry, `{"type": "computer_toolset_20260801"}`, with no `name`, no display dimensions and no beta header.